Brainstorms and prototypes are a pre-implementation pattern in "A field guide to Claude Fable 5" (claude.com, July 6, 2026). The author uses them with Claude in areas that have many unknown knowns, meaning criteria a person can only define on seeing them. Identifying and verbalizing these early is valuable, the author says, because finding them during implementation can be relatively expensive. Small changes in a feature or spec can cause drastically different implementations in code, and reverting previous changes can be more difficult for the agent.